`WebFetchTool20260318Param` is the Anthropic Go SDK struct for the web fetch tool, one of the Anthropic-defined tools for the Claude API. Setting its `UseCache` field to `anthropic.Bool(false)` bypasses the cache. Another Anthropic-defined tool, memory, is available as `MemoryTool20250818Param`. Like the other tools in this family, each is wrapped in `anthropic.ToolUnionParam` with its matching `Of*` field.

```go
fetch := anthropic.WebFetchTool20260318Param{UseCache: anthropic.Bool(false)}
memory := anthropic.MemoryTool20250818Param{}
```